Aisha put her webhook server behind a company proxy. Notifications from the error tracker now come back unauthorized, and a teammate's test deliveries are being quietly ignored.

The Sentry autofix quickstart (anthropics/claude-quickstarts) checks a signature on every delivery to `/webhooks/sentry`. It returns 401 when `SENTRY_CLIENT_SECRET` belongs to a different integration or when a proxy re-serialized the body. The signature covers the exact bytes Sentry sent, so a rewritten body fails the check. Aisha should copy the Client Secret again and look at whether the proxy alters the body.

The ignored deliveries return:

```json
{"ignored": true}
```

That response means the event is not `issue` / `created`, or `SENTRY_PROJECT` does not match the issue's project slug. It is expected for other events; otherwise, the slug needs checking.